Once a quarter, Oleksandr reviews which people were invited into his startup's Console organization as administrators or with the billing role. He runs one request for each role and stitches the results together afterwards.

A single call covers both. The `roles[]` query parameter of the Claude API's List Invites endpoint, `GET /v1/organizations/invites`, keeps only invites whose `role` equals one of the supplied values. The parameter can be repeated, and repeated values are OR'ed together, meaning an invite qualifies if it matches any of them. His query string becomes:

```
/v1/organizations/invites?roles[]=admin&roles[]=billing
```

Which values are accepted depends on the organization type. `admin` and `billing` work for Console and API organizations like his, while Claude Enterprise organizations use a different set of role names.